**Q: Install commands for Claude Models on Google Cloud (Google managed) in Python, TypeScript and C#?**

Each of those three Anthropic SDKs takes a single command.

Python uses the `vertex` extra of the `anthropic` package:

```bash
pip install -U "anthropic[vertex]"
```

TypeScript has a dedicated npm package:

```bash
npm install @anthropic-ai/vertex-sdk
```

C# adds the `Anthropic.Vertex` package:

```bash
dotnet add package Anthropic.Vertex
```

After installing, use the `AnthropicVertex` client in Python and TypeScript, and `AnthropicVertexClient` in C#. These clients send requests to Claude through Google Cloud's Agent Platform and authenticate with Google Cloud's Application Default Credentials.